When an Owner turns down the plugin you wanted in your Claude Team or Enterprise organization's library, open that plugin's page to read the reviewer's reason along with the date. You can then change the plugin and try again with a fresh request. The control for resubmitting is the one you used the first time, **Publish to org**, which returns after a denial.